**Q: We got a `group_member_addition_failed` event in the Claude compliance feed. Safe to conclude none of those people made it into the group?**

That conclusion isn't safe. In the Claude Compliance API (`GET /v1/compliance/activities`), `group_member_addition_failed` says a request to add members to a group failed, but some of the requested members may have been added before the failure happened. The optional `member_ids` array lists the tagged IDs of everyone the request attempted to add, not the ones who were left out. So the event tells you the target group (`group_id`) and the intended members, while any of them could already be in the group. Check the group's actual membership before assuming a person lacks access or before treating the request as having had no effect.